**Q: Rails dev here. I want Claude to return JSON with a fixed shape for ticket triage. What's the smallest request that does it?**

Use structured outputs, which make Claude's response follow a JSON schema sent with the request. The Claude Ruby SDK accepts the raw schema as an ordinary hash. Create a client with `Anthropic::Client.new`, choose a model constant such as `Anthropic::Model::CLAUDE_OPUS_5_6`, and pass `output_config` to `client.messages.create`. Inside it, `format` holds `type: "json_schema"` and your `schema`.

```ruby
client = Anthropic::Client.new

response = client.messages.create(
  model: Anthropic::Model::CLAUDE_OPUS_5_6,
  max_tokens: 1024,
  messages: [{ role: "user", content: "Triage this ticket: checkout page is down for everyone." }],
  output_config: {
    format: {
      type: "json_schema",
      schema: {
        type: "object",
        properties: {
          summary: { type: "string" },
          urgent: { type: "boolean" }
        },
        required: ["summary", "urgent"],
        additionalProperties: false
      }
    }
  }
)
```

Each object in the schema needs `additionalProperties: false`, nested ones included, and unsupported schema features cause a 400 error.